**Supporting 2026-07-28 and 2025-era MCP clients from one TypeScript server**

Clients of the Model Context Protocol (MCP) do not all use the same revision: some speak 2026-07-28, and others begin a connection with the `initialize` handshake from the 2025 era. A TypeScript server running on stdio can handle both groups without a second build, provided the revision is worked out client by client. That per-client negotiation is done by the TypeScript MCP SDK's `serveStdio` function, which takes a factory that creates the server instance.